In a team chat for a crossword-clue generator, someone asks what a move to another Claude model would save. A colleague answers within seconds, quoting token rates from memory, and those numbers start drifting into the budget proposal.

A Claude API cost estimate does not accept rates from that route. Per-model prices always come from Anthropic's Pricing page, never from what anyone remembers, and the cost-optimization workflow treats fetching that page as a required step before any savings are sized. The team opens the page, copies the rate for each model under comparison, and notes the fetch date in the report's assumptions.

Correct prices are still only an input. Spend is judged as cost per completed task, because a model with a higher sticker price can be cheaper if it finishes in fewer turns, and a cheaper model that fails bills its tokens and then the retry.